Repositories whose pull request review workflow for the Claude Code GitHub Action was created before v2.1.229 have an older file that can be brought up to date with two edits, both modeled on the review example provided for Claude Code GitHub Actions. One edit copies in that example's `claude_args` line. The other goes on the workflow's `prompt` line, which gains the `--comment` flag.